**I catch `APIConnectionError` around my Claude calls in Python, and I was about to add another handler so timeouts don't slip past. Necessary?**

Timeouts are already caught. In the Anthropic Python SDK, `APIConnectionError` is raised when the SDK can't reach the API, and a request that times out raises `APITimeoutError`, which is a subclass of `APIConnectionError`. A separate handler is useful only if timeouts deserve their own treatment, and in that case it goes first. The underlying exception is stored in `__cause__`:

```python
import anthropic

client = anthropic.Anthropic()

try:
    client.messages.create(
        max_tokens=1024,
        messages=[{"role": "user", "content": "Hello, Claude"}],
        model="claude-opus-5-6",
    )
except anthropic.APITimeoutError as err:
    print("Timed out:", err.__cause__)
except anthropic.APIConnectionError as err:
    print("Could not reach the API:", err.__cause__)
```

Logging `err.__cause__` records the original exception behind the failure.